**Neither access type is ruled out on these two platforms**

Someone creating profiles for end customers whose Claude requests run on Claude Models on Google Cloud (Google managed) doesn't have to pick a type to satisfy the platform, and the same goes for Amazon Bedrock. Both platforms work with either option. The setting is the user profile's access type, and the two values are `application` and `passthrough`.